**Algorithms, data and computing behind Claude**

Powerful computing, vast datasets for training, and breakthroughs in algorithms are three ingredients in the history of one class of AI system. On the algorithmic side, the transformer architecture is a named example. The systems that these advances made possible are large language models, or LLMs, and Claude is one of them. A learner asked what enabled Claude can point to all three, not to an algorithm alone.